**Blocked and open destinations for a sandbox pod**

A request from a self-hosted Claude Managed Agents (beta) sandbox pod to the cloud metadata server is blocked by default. So is one to a private address range or to an address you placed in `egress.clusterCIDRs`. A request to the public IPv4 internet goes through. On Amazon EKS, on other non-GKE clusters, and on Google Kubernetes Engine (GKE) without Dataplane V2, these rules are the only egress mode offered. They are the default network policies of the `cma-sandboxes` Helm chart.